Ravi leads a platform team that depends on nightly jobs running in the cloud and on browser-based Claude Code sessions. His Claude Enterprise organization is about to move from the chat-only HIPAA configuration to the unified HIPAA configuration, and he asks what will still be running afterward.

The state before the move decides it. Claude Code cloud sessions, Remote Control and cloud scheduled tasks stay on only if they were already on and available to members. A feature that was off, or never set, is off after the Primary Owner applies the configuration. Remote Control has an added dependency: it stays on only if cloud sessions do. Unified Claude, the experience that combines chat and Cowork, starts off.

Ravi's cloud sessions and scheduled tasks were on and available, so they stay on. Remote Control was never set, so it will be off until an Owner turns it on.